Roughly 3 million engineering and security hours a year were saved at one Global 1000 company when an autonomous platform took over its triage of Software Composition Analysis (SCA) findings. In less than an hour, 2.5 million findings drawn from 5,000 container images were processed; 99.5% were removed as false positives and the true ones were auto-remediated. The claude.com case study reporting these numbers credits them to Kai, a cybersecurity startup that runs Claude as its analysis layer.